**The reminder project in "Claude with Google Cloud's Vertex AI"**

The tool use project in the Claude Academy course "Claude with Google Cloud's Vertex AI" teaches Claude to set reminders for future dates. The developer gives Claude custom tools, meaning functions the developer builds so that Claude can do things it cannot do alone. The target exchange is short: the user writes "Set a reminder for my doctor's appointment. It's a week from Thursday," and Claude answers "OK, I will remind you." The course describes this as a goal that takes 3 to 4 custom tools.